**Q: I'm wary of tool search. If Claude doesn't get every tool definition up front, won't accuracy drop or responses slow down?**

Anthropic's tests showed neither. Latency with tool search on the Claude API was neutral, and there is no quality cost for tools the task never needs. The saving depended on the setup: 45% with 500 tool definitions attached, and 20% from deferring the toolset of a GitHub MCP server. The broader lever of input trimming, which removes unneeded input tokens, took a further 21% to 26% off a small triage agent's bill. With tool search, accuracy landed in the same range as it did without it, and trimming was latency-neutral too.